**Does automatic caching follow different rules?**

*I figured Claude's automatic prompt caching was a separate system, maybe cheaper, maybe able to cache tiny prompts. True?*

No. Automatic caching (one top-level `cache_control` field) runs on the same infrastructure as explicit breakpoints (`cache_control` on individual blocks). What changes is who places the breakpoint. These four things carry over unchanged:

- **Pricing:** writes cost 1.25x base input for a 5-minute lifetime or 2x for 1 hour, and reads use the model's own rate.
- **Minimum token thresholds:** the same minimums apply.
- **Context ordering:** the prefix is built from `tools`, then `system`, then `messages`.
- **Lookback window:** the system checks at most 20 block positions per breakpoint when searching backward for a previously written cache entry.